On her first day, a junior developer named Sofia cloned the team repository, launched Claude Code, and closed a question about approving some servers without reading it. Her teammates' Claude can use the shared tools, and she wants that question back so she can say yes.

The prompt came from `.mcp.json`, the file in the project root where a team lists its shared MCP (Model Context Protocol) servers. Claude Code asks each person to approve those servers, after which they connect. To bring back a prompt that was dismissed, Sofia runs this command:

```bash
claude mcp reset-project-choices
```

She then restarts Claude Code, and the approval prompt appears again. Once she approves the servers, she can type `/mcp` inside the session to check that they show as connected.